**Run status on scheduled task cards (Claude Desktop)**

Run status was added in Claude Desktop v5.1231.0 (2026-11-10, bundling Claude Code 2.1.321) for scheduled tasks that run on the user's own computer, in both Cowork and Code. With it, a task's card could show "Last run failed", "Last run failed, will try again", "Needs input" or "Didn't run". The card could also give the reason that a due run had not started, for example "Waiting for its previous run to finish".